A restored database for self-hosted Claude Managed Agents on Kubernetes may not contain a key that an environment still uses. The server's `helm upgrade` generates a replacement whenever it finds that the environment's Secret was deleted, so the repair is `kubectl -n <namespace> delete secret <name>` followed by one more upgrade run. Read the environment key Job's log before deleting anything. A different error means you keep the Secret and solve that problem. The line that calls for deletion is `Secret {namespace}/{name} records key {key}`.